Mintlify's agent supports docs drafting on request. A user describes what they need, and the agent either writes new pages or edits existing ones in the team's style. It then opens a pull request, a proposed change to the docs, for review. The agent is powered by Claude, and Mintlify, a knowledge platform for documentation, includes this capability in its Claude Marketplace listing as "Docs drafting".